**Designated point of contact: official requests for information or documentation**

Anthropic's designated point of contact for authorities and regulators, a dedicated email address, is where official requests for information or documentation are sent. A government authority or regulator making such a request emails Anthropic directly there. Handling these official requests is one of the uses for which the address is reserved, alongside serving as a point of contact for authorities and receiving governmental submissions to remove content.